**A short search-and-replace list for Claude Enterprise report queries**

Porting saved queries from the legacy Claude Enterprise reports to the Usage and Cost Analytics API (beta) touches few filter or dimension names. Requests that filter for Claude Tag need no edit, because `products[]` accepts both spellings, but code that reads the returned `product` must expect `"claude_tag"` where it used to see `"claude-tag"`. The only other change concerns the user filter: the tagged `user_...` IDs stay valid, and they move from `user_ids[]` to `actor_ids[]`.